**Q: We're moving to CMEK on Claude Enterprise, and marketing lives in artifacts. What do I tell them about sharing and about what's encrypted?**

Tell them that under customer-managed encryption keys (CMEK), artifacts can be shared within your organization but not publicly.

Artifact content in conversations and in the **Artifacts** tab is encrypted with your key. That includes Claude Design, Claude Slides, Claude Docs, Claude Data, Claude Motion, Claude Sheets, Claude Whiteboards, and design systems, which are in beta.

Add one caution for anyone with older work. Data from the standalone Claude Design app at claude.ai/design, which is retired, might not be encrypted under your key, even though Claude Design content made in a conversation is.